The Function integration, listed in Claude as the "Function Health" connector, lets members of Function work with their health information inside Claude. Function is a lab testing service, and its members can use the connector to securely view their lab test results, ask health questions, and get nutrition plans. The integration relies on Claude's ability to use remote connectors. It is available to Claude Pro, Max, and Ultra users in the United States.